# How to confirm the HIPAA configuration in Claude Code and Claude Desktop

The HIPAA configuration is an organization setting on Claude Enterprise plans that the Primary Owner applies. After it is applied, run these steps on one managed computer.

1. **Restart Claude Code.** Quit any running session, open a terminal, and run `claude`. A restart fetches the configuration right away. A session that stays open and in use picks it up within about an hour.
2. **Read the startup notice.** Claude Code should print `Per your organization's policy, some features are limited · /status for details`.
3. **Look at the footer.** A `HIPAA configured` tag should sit at the right of the footer, below the prompt. Versions before v2.1.286 showed `HIPAA` there instead.
4. **Enter `/status`.** On the **Status** tab, the `Organization configuration` line should list `HIPAA`.
5. **Check the Desktop toggle.** Applying the HIPAA configuration can turn the Code tab of Claude Desktop off for the organization. If developers use that tab, ask an Owner to make sure the **Desktop** toggle in **Organization settings > Claude Code** is on.
6. **Check Claude Desktop itself.** Reload the app or sign in again, then look for a **HIPAA configured** label in the title bar. On a Mac, the label is visible when you open the sidebar.

These steps confirm local sessions only, not cloud sessions. They also can't tell you which HIPAA configuration the organization has. The earlier configuration for Claude Code (local mode) and Cowork (local mode) and the unified HIPAA configuration produce the same result. To tell them apart, an Owner looks below the **HIPAA configuration** row in **Organization settings > Data and privacy**.